**Is `sandbox_egress_restricted` a real error from Delete Spend Limit?**

*Got a 403 with `sandbox_egress_restricted` on a spend limit delete. Does the Claude API actually return that?*

Yes. `sandbox_egress_restricted` is one of the error codes that the Claude API's beta Delete Spend Limit endpoint, `DELETE /v1/organizations/spend_limits/{spend_limit_id}`, can return, and its HTTP status is 403. The code is delivered as the value of `error.details.error_code` in the response body.

Don't confuse it with the endpoint's other 403 code, `spend_limits_admin_api_writes_not_enabled`, which means the organization cannot retrieve, set or delete spend limits with an Admin API credential. Since the two share a status, error handling needs to compare the `error_code` string to distinguish them.